The Zoom Apps SDK environment variables reference is a file in the partner-built Zoom plugin, within Anthropic's knowledge-work-plugins GitHub repository, that lists the `.env` keys and runtime-only values for a Zoom App. It ends with two notes. One says to keep `ZOOM_APP_CLIENT_SECRET` server-side only. The other concerns environments and reads: "Use separate development and production app credentials."